An event planner is watching a busy team channel where caterers' quotes and venue changes are being debated. She wants a quick answer from an AI model about one of the options, but posting a question there would break the flow of the discussion. Claude in Slack, the Claude app for Slack that Anthropic introduced on October 1, 2025, has an AI assistant panel for this. She opens it by clicking the Claude icon in Slack's AI assistant header, which she can do from any channel. Anthropic describes the panel as a way to access Claude without interrupting ongoing conversations. It is one of three ways to use Claude in Slack, alongside private direct messages with @Claude and mentioning @Claude in a thread.